**Unsigned extensions load despite an old policy**

A school district's device administrator set a rule long ago that only signed extensions may load in Claude Desktop. Now an unsigned one runs on a teacher's laptop.

The profile probably uses former key names. In a breaking change, Claude Desktop v2.37337.1 (2026-10-13) removed three managed-configuration names. Set the replacements to the same values:

| Removed | Replacement |
|---|---|
| `isDxtEnabled` | `isDesktopExtensionEnabled` |
| `isDxtSignatureRequired` | `isDesktopExtensionSignatureRequired` |
| `isDxtDirectoryEnabled` | `isDesktopExtensionDirectoryEnabled` |

An old name became an unrecognized key: its setting stopped applying and the deprecation notice stopped appearing. As a result unsigned extensions load and, on standard deployments, extensions are allowed and the extension directory shows. Earlier notes for third-party deployments had said that extensions would be disabled and only signed ones would load, and the actual behavior differed from that.